Two conditions decide whether a person can have Claude edit their Google Docs, Sheets, and Slides files from a sidebar. On the Claude side, they need a Pro, Max, Ultra, Team, or Enterprise plan. On the Google side, their account has to be allowed to install apps from the Google Workspace Marketplace. Meeting both gives access to Claude for Google Workspace, which is offered as a beta.